Priya, a front-end developer at a furniture retailer, has been asked to put Zoom's automated support chat on the company site and later inside its phone apps. She wants Claude to work from Zoom-specific reference material while she builds.

The Zoom plugin has a skill for this. It is a partner-built Claude plugin in Anthropic's GitHub repository `anthropics/knowledge-work-plugins`, and the skill is named `build-zoom-virtual-agent`, invoked as `/build-zoom-virtual-agent`. Its file is `partner-built/zoom-plugin/skills/virtual-agent/SKILL.md`.

It is a reference skill for Zoom Virtual Agent, meant for use after routing to a virtual-agent workflow. Its description names the work it supports: implementing web embeds, Android or iOS wrapper integrations, knowledge-base sync, lifecycle handling, or troubleshooting. Priya's website chat counts as a web embed, and her phone apps fall under the wrapper integrations.